In Claude Code, `deniedMcpServers`, the denylist of MCP servers, is accepted in all four kinds of settings file: user (`~/.claude/settings.json`), project (`.claude/settings.json`), local (`.claude/settings.local.json`) and managed. For servers that users add, Claude Code merges the entries from every file into a single denylist. Entries that users must not be able to remove have to be deployed by an administrator in managed settings.